**Can someone list input and output prices for all current Claude models side by side?**

*Filling in a cost spreadsheet.*

Here are the Claude Platform prices per million tokens (MTok):

| Model | Input | Output |
| --- | --- | --- |
| Claude Fable 5.2 | $8 | $40 |
| Claude Opus 5.6 | $4 | $20 |
| Claude Sonnet 5.6 | $2 | $10 |
| Claude Haiku 5.5 | from $0.10 | from $0.50 |

Mark the last row in your spreadsheet, because the Claude Haiku 5.5 figures are starting ("from") prices rather than a single fixed rate. Among the other three, each step down halves the cost: Opus 5.6 is half of Fable 5.2, and Sonnet 5.6 is half of Opus 5.6, on both input and output.